Want a Haiku model to drive your tools from a script? Use claude-haiku-5-5, since Claude Haiku 4.5 lacks the ability. Mythos users have four options (claude-mythos-preview, claude-mythos-5, claude-mythos-5-1, claude-mythos-5-2) and Fable users have three (claude-fable-5, claude-fable-5-1, claude-fable-5-2). These models stand alongside the supported Opus and Sonnet versions for programmatic tool calling, the Claude Platform feature in which code run by the code execution tool, `code_execution_20260120` or newer, invokes developer tools.